To put the Zoom Meeting SDK DLLs beside the executable in a CMake build, `${CMAKE_COMMAND} -E copy_directory` is run after the build, from `SDK/x64/bin` to `$<TARGET_FILE_DIR:YourApp>`, where `YourApp` is the executable target:

```cmake
add_custom_command(TARGET YourApp POST_BUILD
    COMMAND ${CMAKE_COMMAND} -E copy_directory
    "${CMAKE_SOURCE_DIR}/SDK/x64/bin"
    $<TARGET_FILE_DIR:YourApp>
)
```

config.json takes a different route, copied to `${CMAKE_SOURCE_DIR}/bin/config.json` by a `configure_file` call with the `COPYONLY` option. Both steps come from the CMakeLists.txt template in the Meeting SDK Windows reference of the partner-built Zoom plugin for Claude.